May 2026 answers two questions about Claude Opus 5, the legacy Anthropic model with Claude API ID `claude-opus-5`. It marks where the training data ends, which is the training data cutoff. It also marks the point up to which the model's knowledge is at its most extensive and reliable, which is called the reliable knowledge cutoff.